In July 2025, a developer at a woodworking magazine was building a reader assistant over decades of archived articles. Her search tool found relevant passages, and she disguised each one as a document to get attributions out of Claude. This pattern, retrieving passages and handing them to the model, is retrieval-augmented generation (RAG).

Search result content blocks were built for it. Anthropic launched them in beta on July 3, 2025, enabled with the beta header `search-results-2025-06-09`. Tools could return search results with proper source attribution, and Claude cited those sources in its responses automatically. The citation quality matched that of web search, and custom knowledge base applications no longer needed document workarounds.

She changed her tool to return search results and added the header. On August 8, 2025, that header stopped being required on the Claude API and Vertex AI.